Before a release, a platform lead named Hana needs to know who worked on a feature, which documents describe it and how the pieces relate, and she would like her coding agent to answer from the terminal. Atlassian Teamwork Graph CLI, a Claude Code plugin, is built on what Atlassian calls its context graph. The listing explains that this graph maps people, content, activities, and relationships across a team's tools, and that it does so in a permission-aware way. Atlassian says the result is that an agent can query and act across the whole organization from the terminal. Hana can therefore ask Claude Code to find the Confluence page related to a feature or to surface risks and dependencies. She installs the plugin and runs `/twg-setup` first.